**Why having the archive isn't enough for an offline first start**

An offline machine can't complete the first start of self-hosted Claude Managed Agents on Docker Compose, even with the release archive already downloaded. The initial build fetches from GitHub releases, from Docker Hub and from the Alpine package repositories. Once the host can reach those, extract the archive, change into its `compose` directory, create `.env` there, and issue the command that builds the stack and starts it:

```bash
docker compose up --build -d
```